# Change review: renaming a group that an Inference hooks rule depends on

**Request.** An administrator at a Claude Enterprise organization wants to rename the group "Finance" to "Finance & Planning".

**Why the Inference hooks owner was consulted.** The organization's AI security server, which returns allow or deny verdicts on governed requests, applies a particular rule set when `actor.groups` contains `{"name": "Finance"}`. The field identifies each group by its name, whether the group was created in claude.ai or provisioned by the identity provider.

**Impact found.**

1. After the rename, the rule that matches "Finance" stops applying to this group's members. The rule has to be updated along with the rename.
2. Names aren't unique. If another group is called "Finance", now or later, the existing rule applies to that group as well.

**Related weakness found while reading the code.** The server handled two shapes of `actor.groups`: a list of name objects, and an empty list, which means the user belongs to no groups. It treated a null or missing value as empty. That third case means the groups are unknown. It occurs on every request with a null `actor.id` (connection tests and many Claude Tag requests are examples) and when Anthropic is unable to look the groups up. A Finance member whose lookup failed would therefore be handled as someone with no groups.

**Decision.** Approved, on three conditions: update the rule's name at rename time, check for other groups that share either name, and add a separate default policy for unknown groups.